A team running an online furniture store keeps its engineering playbooks next to its code. Whenever one changes, a script zips it, uploads it and edits the agent's configuration, and the script keeps breaking.

Claude Managed Agents (beta) can take those playbooks straight from the code base as skills, which are reusable, filesystem-based resources that give an agent domain expertise. The team stores each playbook at `.claude/skills/<skill-name>/SKILL.md` in the repository root and mounts the repository on the session with a `github_repository` resource. At session start, the root `.claude/skills` directory is scanned, and every skill found there becomes available to the agent.

No upload is needed, and the agent's `skills` array needs no entry for them, so the script can go. This works in cloud sandboxes. Amazon Bedrock agents get skills from folders, without a GitHub repository.